Create Skill, the Claude API operation that adds a custom Agent Skill to a workspace, takes either a zip archive or individual file objects. Files are identified by the names attached to them: a `;filename=` suffix in cURL, file name arguments in the SDKs. Whole directories have dedicated helpers, namely `files_from_dir()` in the Python SDK, `Upload::from_dir()` in the Rust SDK and `ant apply` in the CLI. The Python helper is imported like this:

```python
from anthropic.lib import files_from_dir

files = files_from_dir("financial_skill")
```